A research software engineer wants Claude Code always to ask her before Claude messages her sessions on other computers. Her lab's repository already has such a rule committed, and she wonders whether it is enough.

The rule is `isolatePeerMachines`, a Boolean allowed in any settings file that gates cross-machine `SendMessage` behind approval. Its strength depends on the file. A `true` in `.claude/settings.json` applies unless `false` comes from the `--settings` flag, from a `.claude/settings.local.json` that git doesn't track, or from managed settings other than the user-writable Windows HKCU registry. A `true` in managed settings, `--settings`, `.claude/settings.local.json`, or user settings beats any `false`.

She should therefore add `"isolatePeerMachines": true` to `~/.claude/settings.json`. The approval requires v2.1.224 or later, and before v2.1.361 the shared file's `true` also beat any `false`.